**Does the wording of a tool error matter once the flag is set?**

*An upstream API rate-limits my tool. I assumed `is_error: true` says everything, and that the text is only for my logs. This is the Claude API with `claude-opus-5-6`.*

The text is written for Claude, so it deserves care. A generic string like `"failed"` leaves Claude guessing. An instructive message states two things, what went wrong and what to try next, which gives Claude the context to recover or adapt. For your rate limit:

```json
{
  "type": "tool_result",
  "tool_use_id": "toolu_01A09q90qw90lq917835lq9",
  "content": "Rate limit exceeded. Retry after 60 seconds.",
  "is_error": true
}
```

Send that block in a `user` message. Claude might call the tool again afterward, so your loop should still limit retries.